Show notes for a podcast network come out of a pipeline built two model generations ago. After each draft, the pipeline's own code launches a separate checking step, and the prompt also asks for a final verification pass. On Claude Opus 5, runs now consume far more tokens than the notes seem to justify.

This is over-verification. Claude Opus 5 verifies its own work without being told to, so extra checking piles on top of what it already does. The excess has two origins: explicit verification instructions in the prompt, and legacy scaffolding in the harness (the code surrounding the model) that adds separate verification steps.

The fix covers both places. Delete the verification sentence from the prompt, and remove the separate checking step from the pipeline code. Doing so reduces wasted tokens on Claude Opus 5 with no loss in quality.